**`inference_geo` uniformity in multiagent setups**

`inference_geo`, the key in an agent's `model` object that pins the geography serving its model requests, has an additional rule when Claude Managed Agents runs several agents together. A coordinator and the agents on its roster must agree. Either the coordinator and every member carry one identical value, or none of them sets the key. A coordinator pinned to `"us"` cannot be combined with a member pinned to `"global"`, nor with a member that has no pin.